Thomson Reuters has an internal error-remediation tool built on Claude. According to CTO Joel Hron, quoted in Anthropic's article of July 8, 2026, the tool turned a production issue from three hours of root cause analysis into a four-minute fix. Hron commented: "The ability to get back to health within minutes versus hours is a material difference."